A model running a long task can plan against its real capacity if it is told how large its working space is. On Claude Sonnet 4.5 and Claude Haiku 4.5, that space is 200k tokens, and the Claude API states the figure itself by injecting `<budget:token_budget>200000</budget:token_budget>` into each request's system prompt. You never write the tag yourself. This automatic behavior is called context awareness, and it is limited to those two models.